**How to audit a notebook with the cookbook-audit skill**

The cookbook-audit skill in the anthropics/claude-cookbooks repository sets out eight steps for reviewing a Cookbook notebook.

1. **Read the style guide.** Review `style_guide.md` to understand current best practices.
2. **Identify the notebook.** If no path was provided, ask the user for it.
3. **Run the automated checks.** The validation script catches technical issues and generates markdown:

   ```
   python3 validate_notebook.py <path>
   ```

   The script automatically runs detect-secrets, a scan for hardcoded API keys and credentials. Its custom patterns are defined in `scripts/detect-secrets/plugins.py`, and it checks against the baseline at `scripts/detect-secrets/.secrets.baseline`.
4. **Review the markdown output.** The file lands in the `tmp/` folder. It contains the code cells but leaves out their outputs, and reading it saves context compared with the raw .ipynb file. Because `tmp/` is gitignored, review artifacts are not committed.
5. **Review manually.** Read through the markdown version and evaluate it against the style guide and rubric.
6. **Score each dimension.** Apply the scoring guidelines objectively.
7. **Generate the report.** It has four parts. The Executive Summary gives the overall score, 2-3 key strengths and 2-3 critical issues. Detailed Scoring gives each dimension a brief justification with specific examples. Specific Recommendations is a prioritized list of improvements. Examples & Suggestions shows excerpts from the notebook alongside concrete suggestions.
8. **Provide specific examples.** Show concrete improvements with line references, using the style guide templates.